A freelance illustrator keeps her finances in Orla and would like to ask Claude questions about them, such as what her accounts hold and which friend still owes her for a shared trip. She also wonders whether connecting an AI assistant would let it spend anything.

The Orla connector, listed in the Claude marketplace, fits what she wants. It opens a user's Orla books to Claude for reading and light bookkeeping, and nothing else. Accounts and balances, transactions, budgets, net worth and who owes whom all become visible to Claude. The connector records and sorts, and it cannot move money. To set it up, she uses the "Add to Claude" button on Orla's page in the Claude marketplace, after which her questions can be answered from the books she already keeps.